The integration document is the complete project plan written in Phase 4 of Skill 8 (Integration and Synthesis), in the Bio-Research plugin's scientific-problem-selection skill. It has five sections. Problem Selection Rationale comes first. Risk Management contains an assumption analysis table, go/no-go experiments, a timeline with checkpoints and mitigation strategies. Execution Strategy covers fixed vs. floating parameters, decision tree navigation, adversity response protocols and a project ensemble, meaning alternative paths. Communication Plan is fourth. Career Alignment addresses fit with the researcher's trajectory, skills to develop, network to build and next steps.